**What a calendar adds to the Common Room plugin**

*Q: I'm new to the Common Room plugin and would rather not hook up my calendar just yet. What does it actually use the calendar for, and do things break without one?*

Nothing breaks, because the calendar is entirely optional. The Common Room plugin, a partner-built plugin in the anthropics/knowledge-work-plugins GitHub repository, uses its `~~calendar` connector (the placeholder for whichever calendar tool you connect) in two skills. The call-prep skill uses it to pull attendee names automatically from upcoming meetings. The weekly-prep-brief skill uses it to fetch all external meetings scheduled in the next 7 days. When no calendar is connected, both call-prep and weekly-prep-brief fall back to asking you for the meeting details, which you then supply manually.